**Q: Someone told me that Copy.ai's tools gave teams four times the content at a quarter of the cost. Is that really what was reported?**

Yes, that matches Anthropic's case study on Copy.ai, a go-to-market AI platform. The case study said that Copy.ai's Claude-powered tools reduced workloads for marketing teams by enabling them to produce four times the output for a quarter of the cost. It tied two further savings to that efficiency: companies had less need for expensive outsourcing, and they reduced the overhead costs associated with content production.